Lena's setup script runs whenever Claude Code creates a worktree. It ends with `exit 1` when an optional cache step is skipped, which she meant as a harmless warning. Worktree creation now fails every time that step is skipped.

The script is a `WorktreeCreate` hook. Exit code 2 is the usual "stop" signal for Claude Code hooks, but this event has its own failure contract: any non-zero exit code, not only 2, causes worktree creation to fail. Lena changes the optional step so that the script exits 0 and keeps non-zero codes for real problems.

Her cleanup script on `WorktreeRemove` follows a similar rule with one condition. Any non-zero exit code causes worktree removal to fail if the directory still exists afterward.